**Q: In the `/claude-api build-eval` workflow, where do the pilot grading results go, and how am I meant to review them?**

The pilot is a small batch of graded cases used to check the grading method. Its cases are written to a `baseline/` folder under the flow directory, as rows in `results.jsonl` plus one trace file per case:

```
.claude/hillclimb/<flow>/baseline/
  results.jsonl
  traces/<id>_rep0.json
```

Here `<flow>` names the flow being evaluated and `<id>` is the case ID. The report builder is then run on the flow directory and produces `report.html`. You review the pilot by opening that report, not by reading a chat summary of the grades.